In Google Docs, the Claude for Google Workspace add-on (in public beta as of October 6, 2026) supports both small and large edits. Claude can fix a sentence or restyle a heading in place without touching the surrounding formatting. For bigger rewrites, Claude can propose edits as suggestion cards in the sidebar. Each card highlights the passage it would change, and the user can apply or dismiss it.